Kenji handles growth for a furniture retailer that advertises its products in several formats and is about to promote a mobile app. He needs to know whether a single add-on for Claude reaches all of those campaign types or only ordinary search ads.

The Claude marketplace plugin "OG for Google Ads: Manage, Audit & Report" answers this under "What’s included". It includes google-ads, described as "Google Ads with Opus Growth". The campaign types named for google-ads are Search, Performance Max, Shopping, Demand Gen, Display and App campaigns, so both Kenji's Shopping campaigns and his planned App campaign are on the list.

The description of google-ads goes past campaign types. It also names keywords, negatives, search terms, ads and extensions, bidding, audiences and conversion tracking. Kenji can compare those two lists with what his account uses and then choose "Add to Claude" on the plugin's page.